`false` is the value to give `inference.gateway.streaming` to finish turning off streaming in self-hosted Claude Managed Agents, and the change must then be applied. Two things come earlier. The read timeouts of the model gateway and its proxies are raised to match `limits.model_call_timeout` (20 minutes by default), and the server is moved to the `gateway` provider if it uses a different one.